Streaming code for computer use or browser use toolsets in the Claude Messages API gets a member's whole `input` at once, delivered in a single `input_json_delta`. An application that adds `browser_toolset_20260801` or `computer_toolset_20260801` to requests that already send a fine-grained streaming beta header has to remove that header. Its value is `fine-grained-tool-streaming-2025-05-14`, and combining it with a client toolset returns an `invalid_request_error`.